Anyone on a Free, Pro, or Max plan can ask Claude questions inside Claude Academy with no admin's approval, after signing in with their own Claude account. Each question draws on that individual plan's usage. The organization-level switch called Claude in Academy, which Team and Enterprise owners control, has no effect on a sign-in made with a personal Claude account.